After running the OpenSSL commands for a local MCP tunnel (Claude Platform, research preview), a developer still sees **Needs certificate** next to the tunnel's name in the Claude Console. Clearing that badge takes one action on the tunnel detail page: supply the certificate of the developer's certificate authority, by uploading it or pasting its contents. In the quickstart that file is `data/ca.crt`, and the control that takes it is **Add certificate**.